**`policyHelper`: when a change takes effect**

`policyHelper` is one of the delivery control keys in Claude Code managed settings, the policy an organization deploys to its developers. Unlike most managed changes, a new or edited `policyHelper` entry doesn't reach a running session and instead applies at the next launch. Server-managed settings may shadow the helper at that launch. In that case, the helper runs as soon as a fetch reports that those server-managed settings were removed.